A town library has thousands of catalog records with inconsistent subject lines, and its one developer plans a TypeScript script that asks Claude to tidy them. He is about to hand-write the HTTP requests when he stops to look for an official package.

That package is the Claude API TypeScript SDK, published as `@anthropic-ai/sdk`. Getting started takes three moves, beginning with the install:

```bash
npm install @anthropic-ai/sdk
```

Next come the import and the client. `Anthropic` is the package's default export, so it is imported without braces:

```typescript
import Anthropic from "@anthropic-ai/sdk";

const client = new Anthropic();
```

Called with no arguments, the constructor finds credentials in the environment: `ANTHROPIC_API_KEY`, or `ANTHROPIC_AUTH_TOKEN`, or a profile from `ant auth login`. The key therefore stays out of the script. From there, each catalog record can be sent with `client.messages.create`.